Two pieces of setup come ahead of the join call when an iOS app follows the Zoom plugin's pattern for entering a Zoom Video SDK session. The SDK is initialized with its initialization parameters, and then `self` is assigned as the SDK's delegate:

```swift
try videoSDK.initialize(with: initParams)
videoSDK.delegate = self
```

Only after those two statements does the Swift code call `videoSDK.joinSession`. This ordering appears in the iOS Session Join Pattern, an example in the `video-sdk` skill of the Zoom plugin for Claude.